**The opening block of the `matter.md` template**

`matter.md` is the file describing one matter (client engagement) in the matter-workspace skill of Anthropic's claude-for-legal product-legal plugin. Its template begins with a work-product header that follows the plugin config's `## Outputs` section and differs by role, as set under `## Who's using this` in the practice-level CLAUDE.md. A title and four fields follow:

```markdown
# Matter: [Client] — [short description]

**Slug:** [slug]
**Opened:** [YYYY-MM-DD]
**Status:** active
**Confidentiality:** [standard / heightened / clean-team]
```